`<config_dir>` stands for the directory in which the Claude SDK finds Anthropic profiles, the named configuration files that it shares with the `ant` CLI. Its location is the value of `$ANTHROPIC_CONFIG_DIR` if that variable is set. Without it, the path depends on the operating system: `~/.config/anthropic` for Linux and macOS, and `%APPDATA%\Anthropic` for Windows. The `configs/` and `credentials/` files and `active_config` all live beneath it.